Priya is building a Claude Code plugin that files her team's code reviews as Asana tasks. She wonders whether she has to assemble the request payload herself.

She doesn't. The tool-usage reference of the mcp-integration skill, part of Anthropic's plugin-dev toolkit, explains that Claude automatically structures calls to MCP (Model Context Protocol) tools from each tool's schema, the definition of its parameters. The reference illustrates the call that Claude generates internally:

```typescript
// Claude generates this internally
{
  toolName: "mcp__plugin_asana_asana__asana_create_task",
  input: {
    name: "Review PR #123",
    notes: "Code review for new feature",
    workspace: "12345",
    assignee: "67890",
    due_on: "2025-01-15"
  }
}
```

`toolName` holds the full tool name, and `input` is an object holding the parameters. Priya's command can name the tool and describe the details to gather, and she can view the schema with `/mcp`.